**Python: which class do I instantiate for Managed Agents on Bedrock, what host does it hit, and do I pass keys?**

Use `AnthropicBedrock` from the `anthropic` Python package:

```python
from anthropic import AnthropicBedrock

client = AnthropicBedrock()
```

This client sends Claude Managed Agents requests to `https://bedrock.{region}.amazonaws.com/anthropic`, where `{region}` stands for the AWS region. You don't have to pass keys to the constructor, because the client locates your credentials through the default AWS credential chain.

Before you create it, set `AWS_REGION` to a region that offers Claude Managed Agents and unset `AWS_BEARER_TOKEN_BEDROCK`. Claude Managed Agents on Amazon Bedrock is in beta.